The system cards for Claude Haiku 5.5, Claude Sonnet 5.5 and Claude Opus 5.5 are three separate documents, each giving detailed documentation of one model. The Claude Haiku 5.5 System Card is at https://www.anthropic.com/document/claude-haiku-5-5-system-card, the Claude Sonnet 5.5 System Card is at https://www.anthropic.com/document/claude-sonnet-5-5-system-card, and the Claude Opus 5.5 System Card is at https://www.anthropic.com/claude-opus-5-5-system-card. Of these three URLs, only the Opus one has no `/document/` segment.